`passthrough` is the access type that a platform sets on a user profile when the end customer buys API access from it, under Enterprise Frontier Safeguards (EFS) on Amazon Bedrock. The user profile is what identifies that end customer to Anthropic. A second variation concerns customers who have a profile already and are keeping it: the platform marks the existing profile as eligible and skips creating another.